**Half our people are on VDI. Will Cowork work there?**

Only where the hosting platform exposes nested virtualization to the desktops. On virtual desktop infrastructure, each Windows desktop is already a virtual machine, and Claude Desktop for Claude for Government has to start its own virtual machine inside it for Cowork (the app's agentic workspace) and for Advanced file analysis in Chat. To find out where you stand, pick one desktop from every pool and run the Cowork readiness check on it, as an administrator. Offer Cowork and Advanced file analysis in Chat to virtual desktop users only in the pools that pass. If desktops reset at sign-out, keep each user's Windows profile as well.